**Two storage questions for Claude Mythos 5.2. Some `thinking` blocks come back empty, so can my database skip them? And does it matter which of our accounts resumes a saved chat?**

Store the empty ones too. Pass `thinking` blocks back unchanged on every turn, and that includes blocks with nothing in them, so your save-and-load path has to preserve them exactly.

The account matters as well. The API drops Claude Mythos 5.2 thinking blocks that another account produced. Replay each stored conversation through the account that created it, or through an account linked to that one. Recording the originating account next to each saved chat gives your resume logic what it needs to route correctly.